**Upgrading to Claude Team from an iPhone subscription**

I subscribed to Claude Pro through the Apple App Store. I heard the Team upgrade cancels your old plan and converts your account automatically. True for me too?

Not by default. Apple doesn't let third parties cancel App Store subscriptions, so Pro or Max subscribers who signed up that way are upgraded to a new, separate Team organization. An in-place upgrade, which keeps your existing organization and its ID, is still reachable in two steps: cancel your iOS subscription, then wait for its billing period to end before upgrading. The automatic cancellation and prorated refund you heard about belong to in-place upgrades.